**Q: Got a prompt I can paste into Claude Cowork for month-end headcount recon?**

Claude Academy's sample, written for a March close, reads:

```
Reconcile March headcount across the Workday roster, the FY26 plan, and payroll in the GL. Match by cost center and employee ID, list every difference (unplanned hires, budgeted heads still open, roster entries with no payroll, contractors miscoded as FTE), and write the reconciliation by cost center to the close folder.
```

Run it with your working folder selected (the example uses `FY26-Close / Headcount / March`), after giving Claude access to that folder in the Claude desktop app. GL means general ledger and FTE means full-time equivalent. The prompt names the three sources, the match keys, four difference categories, and how and where to write the output.